`client.messages.create` in the Anthropic Python SDK can combine a mid-conversation system message (a `role: "system"` entry in `messages`) with automatic prompt caching, enabled by the top-level `cache_control` argument. This Claude Opus 5.6 request keeps its standing instruction in `system` and appends a new rule after the last user turn.

```python
client = anthropic.Anthropic()

response = client.messages.create(
    model="claude-opus-5-6",
    max_tokens=1024,
    cache_control={"type": "ephemeral"},
    system="You are a code review assistant. Be concise.",
    messages=[
        {"role": "user", "content": "Review process() in utils.py for performance issues."},
        {"role": "assistant", "content": "The list comprehension is fine for small inputs. For large inputs, consider a generator to avoid materializing the full list."},
        {"role": "user", "content": "Now review the calling code that invokes process()."},
        {"role": "system", "content": "From now on, every suggestion must include explicit type annotations."},
    ],
)
```